A maintenance calendar at a boatbuilding yard has no entry for the deployment that links Claude to the parts ledger. The developer who installed it reasoned that the software created its own certificates and keeps renewing them, so there was nothing to schedule.

That reasoning misses one deadline for MCP tunnels in Claude Enterprise. The yard uses a setup token, so the tunnel stack's setup component does issue and renew the server certificate. The certificate authority (CA) is a separate matter. Under any certificate option, whether setup token, your own CA, or your own server certificate, you must replace the CA in time before it expires.

The developer should look up the deadline under Track expiry dates in the MCP tunnels documentation and put the CA replacement on the calendar ahead of it.